`X_PeakVI` is the key in `adata.obsm` under which the PeakVI reference of the scvi-tools skill, in Anthropic's Bio-Research plugin, stores the latent space of a trained PeakVI model. The representation comes from `model.get_latent_representation()`. Scanpy then uses it for clustering and visualizing the scATAC-seq cells: neighbors are computed on it with `n_neighbors=15`, followed by UMAP and by Leiden clustering at resolution 0.5.

```python
adata.obsm["X_PeakVI"] = model.get_latent_representation()

sc.pp.neighbors(adata, use_rep="X_PeakVI", n_neighbors=15)
sc.tl.umap(adata)
sc.tl.leiden(adata, resolution=0.5)
```